**Q: If the model emits a malformed tool call, what does Claude Code do with the bad output when it tries again?**

It drops it. Claude Code 2.1.251 improved the retry that happens when the model's tool call is malformed: the broken output is removed from the retry context, so the next attempt doesn't carry the malformed call along with it.

The improvement includes Bedrock, Vertex, and Foundry. If you run Claude Code 2.1.251 through any of those three providers, a retry after a malformed tool call leaves the broken output out of the context there as well.